# Troubleshooting `wag` credentials

These entries cover self-hosted Claude Managed Agents with workload authorization grants (beta). A `wag` credential is the vault credential type through which the server obtains an OAuth token for an agent calling an MCP server.

**The create response shows `scope` as `null` or omits it.** Delete the credential and add it again; do the same if a tenant that you sent is absent or `null`. If you piped `auth` into the `ant` CLI, that may be the reason, because certain releases lose `scope` from standard input without an error. Supply it through the `--auth` flag:

```bash
ant beta:vaults:credentials create \
  --vault-id vlt_011CZkZDLs7fYzm3hXhGLUvx \
  --display-name Tickets \
  --beta managed-agents-2026-04-01,self-hosted-2026-12-01 \
  --auth '{type: wag, mcp_server_url: "https://mcp.example.com/tickets", scope: "tickets:read"}'
```

Both betas appear because passing `--beta` overrides the default one.

**Validating the credential returns `400`.** That result is expected from the validation endpoint for OAuth credentials, which has no way to test the `wag` type. Verify the grant through test sessions: one with only this vault, one with no vault, one with an agent unknown to the authorization server, and one requesting a scope that the agent can't have, followed by a check of the server logs.

**One of those tests failed and the cause is now fixed.** Rerunning only the failed test is not sufficient. Let 5 minutes pass, then repeat all of them in order. Use new sessions for the rerun, and hold agents back from relying on the grant until every test passes.